**Versioning the case set and grader together**

Joint versioning of the case set (the test inputs) and the grader (the function that turns an output into a score) is one of three practices that keep a Claude API eval reproducible over time. The other two are pinning dependencies and specifying the environment. A warning comes with the grader's version: scores produced before a grader change are not comparable with scores produced after it.